The owner of a three-person agency that builds apps for clients without code is deciding whether AI offerings are worth adding. He wants to know what his peers make and whether activity is rising.

The Claude customer case study on Bubble, the no-code app development platform, describes both. Builders in the Bubble ecosystem were shipping Claude-powered apps through the platform, including chatbots, content generation tools and document analysis workflows. Agency partners were building Claude-powered templates and plugins that other Bubble users could deploy, which the case study says makes adoption compound. On the trend, it reports that Claude API integrations on Bubble had moved upward over the prior year, with Q1 2026 the strongest quarter to date as of the case study. It gives that direction without integration counts.